**Taking a tag off a claude.ai project**

Before removing a project tag in Claude Enterprise, check whether its tag key (the category) or its value is archived, because in either case the tag can't be put back. Removal uses the same beta Admin API update request that sets tags, with `null` in place of a value. Python code writes this as `None`, and the reply lists the remaining tags:

```python
client = anthropic.Anthropic()

project_tags = client.beta.organization.apps.projects.tags.update(
    "claude_proj_01KGp4eZNug9ri4kE35RSppq",
    tags={"team": None},
)

for key, value in project_tags.tags.items():
    print(f"{key}: {value}")
```